**Q: I've always figured a worker is either a contractor or an employee, one answer for everything. Does the employment-legal worker-classification skill treat it that way?**

It does not. According to the worker-classification skill in Anthropic's employment-legal plugin, a classification may need to serve several legal purposes: federal payroll tax, FLSA wage/hour, state wage/hour, unemployment insurance, workers' compensation and benefits eligibility. Different purposes are often governed by different tests, and the answers can diverge.

The skill points out, for example, that the test governing federal payroll tax may not be the one governing state wage/hour, unemployment or workers' compensation. For that reason the intake asks which purposes the classification must serve, and Claude is told to run each purpose on its own track.